Lena sells handmade ceramics and has Claude watch a clay supplier's price page through the TinyFish plugin. Her studio closes for a month in summer, and she wants to know whether the recurring check can be put on hold and picked up again afterwards.

TinyFish calls such a recurring check on a web page or search topic a monitor, and the plugin lists eight monitoring tools:

```
create_monitor
get_monitor
list_monitors
update_monitor
run_monitor
pause_monitor
resume_monitor
cancel_monitor
```

The pair named for Lena's situation is `pause_monitor` and `resume_monitor`, which are listed separately from `cancel_monitor`. The remaining names cover creating a monitor, getting one, listing them, updating one and running one.